**How to Set Up Pendo's Novus and Investigate a Ticket with It**

Novus finds and fixes usability issues in customer applications and runs on Claude Managed Agents. Its maker, Pendo, is a medium-sized North American software company whose product analytics and AI tools help companies understand user behavior and drive product adoption. These steps follow the description given by Pendo's Chief AI Officer, Zain Lakhani.

1. **Link the codebase.** Connect your code on GitHub.
2. **Install the snippet.** The Novus snippet detects clicks and records session replays.
3. **Read the insights as they arrive.** Novus surfaces them continuously. An insight might report a drop in the funnel from checkout to order confirmation and come with a pull request, which Managed Agents generates.
4. **Question the audit trail when a ticket is vague.** Pendo exposes everything in Novus as an audit trail. Given a ticket that says only "checkout page is broken," a developer can talk to Novus to get exact details: where the rage clicks were, where the session replay went blank and what is happening in the funnel.
5. **Ask from Claude Code.** Pendo offers an MCP, an interface that Claude Code can call to reach Novus. When it is called from Claude Code, Pendo spins up a managed agent session behind the scenes, which does the research and returns results.
6. **Use the skills alongside the MCP.** Lakhani said Pendo found skills really important, "because otherwise you're kind of guessing on how to use the MCP effectively."

Working from Claude Code is the common pattern among these users. According to Lakhani, over 90% of Pendo customers who use the MCP and skills use them inside Claude Code.